An independent bookshop runs its storefront on a TypeScript server. To suggest novels with similar themes, its developer has sketched a separate little Python service whose only job is to turn blurbs into numbers, assuming Python is the sole way in.

That extra service is optional. The numbers in question are embeddings, vector representations of text used to measure semantic similarity. Anthropic has no embedding model, so Claude Platform's embeddings guide describes Voyage AI by MongoDB, which can be reached in three ways:

- the official `voyageai` Python package;
- HTTP requests to the Atlas Embedding and Reranking API;
- Voyage AI's official TypeScript client.

The bookshop can use the TypeScript client inside its existing server. With a model API key from MongoDB Atlas, the client's `environment` option must be set to `https://ai.mongodb.com/v1`. Sending HTTP requests from the same server is the other route that involves no Python.